Claude Code on the web changed how it routes some tool traffic in version 2.1.239. Requests that Bash and other tools make to non-API anthropic.com hosts, such as the www and docs hosts, now go through the session's network proxy. As a result, the allowed domains of the user's environment apply to those requests.